As soon as a student enters a session, Mei's music-lesson app for Windows tries to show the student's camera. The request keeps failing with error 2, and the teacher sees no picture.

Mei's app uses the Zoom Video SDK for Windows, and she placed the video subscription inside `onUserJoin`, the callback for a user joining. The video-sdk/windows skill in the partner-built Zoom plugin says this is the wrong place, because video may not be ready when the user joins. It says to wait for the video status change callback, `onUserVideoStatusChanged`, and subscribe there. The skill's quick reference gives the same fix for "Video subscription returns error 2": subscribe in `onUserVideoStatusChanged`. Mei moves her subscription code out of `onUserJoin` and into that callback. The skill's Video Rendering example, `examples/video-rendering.md`, covers the pattern.